**Q: To improve an Agent Skill that already exists, should I just keep inventing more test scenarios for Claude?**

For an existing Skill, use actual tasks from real workflows instead. The method is an observe-refine-test cycle with two Claude instances: Claude B, the agent that has the Skill loaded and does the work, and Claude A, the expert that helps refine it.

Hand Claude B real work and note where it struggles, where it succeeds, and where its choices surprise you. Share the current `SKILL.md` with Claude A and describe what you saw. Review its recommendations, update the Skill with the refinements, and test again with Claude B on similar requests. Repeat as new scenarios come up, so each iteration rests on real agent behavior.